The agent in Anthropic's webinar "Cooking with Claude: Building an SRE Incident Response Agent" uses two kinds of tools together. One kind is the built-in toolset of Claude Managed Agents. The other is custom tools, which the developer's own application handles. Mixing the two is among the topics that this SRE (site reliability engineering) session teaches.